**Practice exam: data controls on Claude Platform, with answer key**

Background: Enterprise Frontier Safeguards (EFS) is a beta Zero Data Retention offering for eligible organizations and requires the organization's own bucket. A workspace on Anthropic-managed storage is not on EFS.

**1.** Which pair does Enterprise Data Controls offer on Anthropic-managed storage?
(a) Your own bucket and higher rate limits
(b) A customer-managed key and turning off Anthropic Human Review
(c) Zero Data Retention and no automated monitoring

**2.** Which action can turn on Access Transparency?
(a) Only the customer-managed key
(b) Only turning off Anthropic Human Review
(c) Either one

**3.** Where can a customer-managed key be used?
(a) With EFS only
(b) With EFS or with Anthropic-managed storage
(c) With Anthropic-managed storage only

**4.** EFS has taken effect for a workspace. A request in it names a model that doesn't require data retention. What happens?
(a) EFS applies
(b) EFS skips the request

**Answer key**

1. (b). Those are the two controls. The workspace is still off EFS, since Anthropic stores encrypted copies of its prompts and responses.
2. (c). Each of the two Enterprise Data Controls options is able to turn on Access Transparency by itself.
3. (b). The key encrypts the organization's data and is held in the organization's own key management service. Both storage arrangements accept it, and with EFS it is the recommended choice over an Anthropic-managed key.
4. (a). The model named has no bearing once the workspace is on EFS. An organization that wants EFS on part of its traffic must place that part in a separate workspace.